Nobody at the small firm behind a museum audio-guide writer wants to script a one-time setup. The founder, an Organization Admin, has already connected the company's bucket and would like to finish in the browser.

The Claude Console can create an Enterprise Frontier Safeguards (EFS) workspace on Claude Platform:

1. On the Workspaces page, follow **Create workspace**.
2. Select **Enterprise Frontier Safeguards**.
3. Select the bucket for both storage settings.
4. Select a customer-managed key if the company uses one. Attaching it is permanent.

The page may ask a question about end users. The founder answers it with the test for promptable and non-promptable offerings. After a **No**, there are two options: pick a user profile for the whole application, or let setup create one, which sends Anthropic the answer.